**Exercise: three Claude Managed Agents jobs and their web tools**

Background: a Claude Managed Agents environment is a reusable template for containers that Anthropic starts, scales and orchestrates, and different use cases can each have their own. `web_search` and `web_fetch` are tools in the agent toolset that run on Anthropic's servers. For each job below, decide how the tools should be configured.

**Job A** reformats spreadsheets in an environment with `unrestricted` networking.

*Answer:* The environment does not restrict either tool, and the same is true of self-hosted environments. The job has no use for the web, so set `enabled: false` on each tool's `configs` entry in the agent toolset.

**Job B** runs under `limited` (deny-by-default) networking with `allow_mcp_servers: true` and `allow_package_managers: true`, and no `allowed_hosts`. Its author expects `web_fetch` to read a package's page on PyPI.

*Answer:* It cannot. Neither flag adds hosts for the web tools, and with no hosts listed, no fetch returns a page and no search returns a result.

**Job C** summarizes articles from one news site under `limited` networking.

*Answer:* Two settings are involved. The site goes into the environment:

```json
{
  "networking": {
    "type": "limited",
    "allowed_hosts": ["news.example.com"]
  }
}
```

It also goes into the tool's `allowed_domains`, which sits beside `enabled` on the `configs` entry; `blocked_domains` is available there for shutting sites out instead. One side effect comes with the environment entry: `news.example.com` is now reachable from the sandbox container as well, not just by the web tools.